**How to diagnose Claude Code Remote Control on a VPN or proxied network**

Remote Control links a local Claude Code session to claude.ai/code and the Claude mobile app. A restrictive network can break it at two points: loading the organization's policy and fetching connection credentials. Identify the message, then follow the matching steps.

**If the policy didn't load**

From `/remote-control` or `claude remote-control` you see `Couldn't verify your organization's policy for remote control.` with next steps after it. When auto-connect tries at session start, the text is `couldn't verify your organization's policy — check your network connection and try again`, labeled `Remote Control failed` in the notification and `Remote Control disconnected` in the conversation, and Remote Control stays off for that session.

1. Restore connectivity first.
2. Restart Claude Code when the message asks for a restart.
3. Run `/remote-control` or the original command again.
4. For a repeat failure, look at the `Organization policy` line in the output of `claude doctor` to learn why loading failed.

**If you see "Remote credentials fetch failed"**

Claude Code couldn't get the short-lived credential from the Anthropic API that it needs to establish the connection.

1. Start a session from your shell with a debug log:

```bash
claude --remote-control --debug-file claude-debug.log
```

2. Search `claude-debug.log` for `code-session` to read the full error.
3. Check whether a firewall or proxy is blocking the outbound HTTPS request. Remote Control needs to reach the Anthropic API on port 443.
4. Look for `Session creation failed — see debug log`. When that line also appears, the failure came earlier in setup, and the same `code-session` search locates the error.